**SEP-3392: Extension Lifecycle (Model Context Protocol)**

SEP-3392, titled Extension Lifecycle, is a Process SEP for the Model Context Protocol (MCP). It was created on 2026-09-25 and has Final status. The proposal changes process only and alters no message on the wire. Because it is a Process SEP, it has no protocol reference implementation. What it lands on reaching Final is a set of documentation changes and moves of extension specifications into stage directories such as `specification/beta/` and `specification/stable/`. As a Final SEP it is a historical record of the accepted design, and the current MCP specification holds the authoritative requirements.